For daily API collaboration and testing, Postman's own engineering teams took up an Anthropic tool. Postman is the company whose product more than 40 million developers use to build, test, and manage APIs. According to Anthropic's customer case study on the company, the tool adopted across those engineering teams was Claude Code.